**Troubleshooting: token counting returns "The block is bound to a different conversation"**

**Symptom.** Your application calls `/v1/messages/count_tokens` before each Claude API request on a model with preserved thinking, such as Claude Fable 5.1. The counting call fails with a 400 containing:

```text
messages.7.content.0: Invalid `signature` in `thinking` block. The block is bound to a different conversation.
```

**Cause.** Preserved thinking ties a thinking block to the `system` prompt, `tools` and messages that preceded it, and something in that history was edited. The counting endpoint verifies replayed blocks just as `/v1/messages` does. Since your code counts first, the rejection surfaces there. With `thinking.block_binding.prefix_mismatch_behavior` set to `error` you get this 400; with `drop_block` the count succeeds with a 200 and omits the failed block from the total.

**Locating the edit.** The API reports breaks through the 400 text, the `input_transformations` array and the `anthropic-thinking-prefix-mismatch` header. None of them names a line of your code. Narrow it down in three stages:

1. *Where in the request?* If the header arrived, read its `pattern` and `changed_validated` fields. It is unpublished and may change or stop, so do not depend on it.
2. *What changed?* Diff the consecutive requests.
3. *What wrote the change?* Scan the code for the logic responsible.

**When the header is missing.** Log a digest on the client for each request: one hash of the canonical `system`, one of the `tools` keyed by name, and one of `messages` up to each replayed thinking block. The request whose digest differs is the one that follows the edit.

**Sizing the damage.** The counting response has no `input_transformations`, so replay on `/v1/messages` to learn how many blocks were lost.